**How do I start sharing my bot's screen with the Zoom Video SDK for Linux, and does the same object let me see what other people share?**

It handles only your own share. The singleton-hierarchy guide in the partner-built Zoom plugin's video-sdk skill (repository anthropics/knowledge-work-plugins) describes the Share Helper, `IZoomVideoSDKShareHelper`, as the control for your outgoing screen share. You get it from the SDK object created by `CreateZoomVideoSDKObj()`:

```cpp
IZoomVideoSDKShareHelper* share = video_sdk_obj->getShareHelper();

share->startShare();
share->stopShare();

bool isSharing = share->isSharingOut();
```

`isSharingOut()` tells you whether you are currently sharing. Receiving someone else's share goes through a different path: find that participant's user object and subscribe to the raw data pipe returned by its `GetSharePipe()` method.